**Several sizes in one Claude Design file**

*I thought Claude Design was somewhere separate I had to go, and that each graphic size needed its own design. I need two LinkedIn images plus a sales sheet. Three separate jobs?*

One request can cover all three. You can use Claude Design in any chat with Claude, and the design opens beside the chat. A single design can hold several artboards, one for each format, on one canvas. For your launch, ask for one design with three artboards: a LinkedIn square, a LinkedIn wide image, and a US Letter one-pager for sales. Name each artboard in your message so that Claude knows which formats you need.